**Q: One conversation went through Claude Opus 5.5, then Claude Sonnet 5.6, and now I want Claude Fable 5.2. Do I only check the last hop?**

Check each model that left thinking blocks in the history, one at a time, against the destination. Thinking blocks are Claude's reasoning from earlier turns, and a model with preserved thinking reads only some other models' blocks. Here, Claude Fable 5.2 reads the Claude Opus 5.5 blocks but can't read the Claude Sonnet 5.6 blocks. The unreadable ones cause no error: the API drops them for that request and doesn't bill them. Model switches work the same way on every platform, so the answer doesn't differ between the Claude API, Google Cloud, and Microsoft Foundry.